Polishing a proof is the job of the proof-writing steps that come after the rounds, so extra rounds spent on it are ruled out in `/math-proof:siege`, the multi-agent skill of the math-proof plugin. Waves of worker queries run only to arrive at round MIN_ROUNDS are ruled out too. When the ledger already holds a settled goal with its two audits ahead of MIN_ROUNDS, the judge has exactly two options: end the rounds by concluding, or adopt a raised goal and write a new wave aimed at it.